`CLAUDE_CODE_OAUTH_TOKEN` is short-lived, and a Claude Code self-hosted runner rotates it over the session's stdin. A wrapper script that severs stdin blocks those rotations, which is the likely cause when every call begins failing about 30 minutes into a session. Check by searching the runner's log for `WARNING:` lines that contain `NOT delivered` or `reports that its stdin has closed`. This check requires Claude Code v2.1.352 or later on the runner and in the session. Self-hosted environments are in public beta on Team and Enterprise plans.